Luca draws a weekly webcomic, and his feelings about AI are too tangled to put on paper. The "Starting Position Snapshot" exercise in the Claude Academy course "AI Fluency for Creative Work" gives him three things to write.

First comes his gut stance: one unpolished paragraph on his current relationship to AI in his creative work, whether curious, hostile, already using it, avoiding it, conflicted, or whatever is true. Part I asks which of five concerns resonates most and what specific experience or fear sits behind it. The five are authenticity anxiety, dependence, settling for good enough, slop fatigue and guilt by association, and "What I do is worthless." Part II is one sentence completing "By the end of this course, I want to be able to..."